**Q: I'm new to this. My tool returns numbers inside a sentence, and I'd rather Claude got them as exact fields. Is there a slot for that?**

Yes, it's called `structuredContent`. In the Claude Agent SDK it is an optional JSON object on a custom tool's result, and it sits beside the `content` array, not inside it. Use it for raw values that Claude can read as exact fields instead of parsing them out of a text string or an image.

A TypeScript `tool()` handler sets it directly on the object it returns:

```typescript
structuredContent: {
  series: "temperature_2m",
  unit: "fahrenheit",
  points: [62.1, 63.4, 65.0, 64.2]
}
```

Python behaves differently. The `@tool` decorator doesn't forward `structuredContent`, so a Python `@tool` handler should return a text block containing the JSON instead.